An Owner at a furniture manufacturer that uses Claude Enterprise wants to switch on the company's own Google Cloud KMS key for an afternoon, see what staff notice, and roll back if they complain.

There is no rollback. On Claude Enterprise, a customer-managed encryption key (CMEK) is a key from your cloud account that covers the whole organization, and adding it can't be undone. The key can't be removed from the organization or replaced. If the key is deleted, Anthropic can't recover the data it protects.

An afternoon trial would also reach everyone, because adding the key turns off or changes some features for every user. To try CMEK first, use a separate organization. Before adding the key to the main one, the Owner should know which features turn off or change, and tell users afterward.